**Version Drift in the Zoom Meeting SDK React Native Wrapper**

The Zoom plugin is a partner-built Claude plugin for planning, building, and debugging Zoom integrations, kept in Anthropic's knowledge-work-plugins repository on GitHub. Among its troubleshooting files is version drift guidance for the React Native wrapper of the Zoom Meeting SDK. The guidance gives its own reason for existing: the wrapper and the native SDKs evolve. Version drift here means the change from one release to the next that a React Native app has to account for when it upgrades.

Five practices follow from that premise. The first concerns option names, which the plugin advises reconfirming on each wrapper upgrade. The second concerns the numeric meeting codes that are returned, which are to be treated as versioned behavior, that is, as behavior tied to a given version.

Testing is the third practice. After an SDK bump, meaning a move to a newer SDK version, the plugin says to re-test both the join flow and the host-start flow, so that neither is left unchecked. The fourth practice splits the work by platform: flags specific to Android and flags specific to iOS are validated separately.

The last practice looks at the app's framework. The Zoom plugin advises reconfirming the React Native framework compatibility window and the status of Expo support, since these sit alongside option names, meeting codes, flows and flags as things to check again when versions change.